Writing responsive ad headlines and descriptions for Bing Search, and checking whether a landing page matches the ad's message, works on mobile and is clear about conversion, are tasks handled by a single skill in the Microsoft Ads Optimizer plugin from Automations.app. Its name is microsoft-ads-ad-copy.